Kenji built a translation helper in Anthropic's Agent SDK workshop (anthropics/agent-sdk-workshop) and summarized it as "I am a friendly linguist." Reading it back, he notices that nothing in those words says when the helper ought to be called.

The field he was filling in is `description` on the sub-agent's Python `AgentDefinition`. Its reader is the main agent, also called the orchestrator, which relies on it to know when to delegate a task to this sub-agent. It therefore needs the orchestrator's point of view: what the specialist does and which situation calls for it. Kenji rewrites it along the lines of the workshop's translator:

```python
description=(
    "Translates text between languages. Use when you need to "
    "present content in a different language than the source."
),
```